**Worked example: an unresolved position and an uncovered account**

This hypothetical run follows the instructions of the `portfolio-rebalance-review` skill in Anthropic's Claude for Financial Advisors plugin. An advisor asks for a full rebalance prep for the Harrington household.

*The proxy.* The analytics platform reads only saved portfolios, and one of the household's positions won't resolve there. The advisor says, "Just pick something similar." The skill does not treat that as the advisor naming a proxy, meaning a substitute for the position. A proxy is never Claude's own pick, and no portfolio may be saved to the platform on positions that the advisor didn't supply. Claude is therefore not to save a portfolio containing a stand-in of its own choosing.

*The wash-sale check.* Suppose the household has three accounts, and holdings and tax-lot detail were gathered for only two. A wash sale involves a loss sale and a repurchase close in time. The skill has Claude coordinate wash sales across the two accounts it actually has detail for, and state that the check did not cover the third.

*The writes.* At most, this run leaves two saved portfolios on the platform: the current book, and the proposed book if the advisor asks to compare current against proposed. Each requires the advisor's agreement. These are the only writes the skill is meant to make. It does not save a proposal or a model to the analytics platform, and it does not alter the platform's advisory-fee preference.